Developers building for iOS 27, macOS 27, visionOS 27, or watchOS 27 (beta) got a route to Claude from inside Apple's Foundation Models framework on June 9, 2026. Calls went through the `LanguageModelSession` API already used for Apple's on-device model, while Claude itself ran server-side as a `LanguageModel`. What made this possible was a Swift package from Anthropic, released as a beta.